**What a `fallback` block records and when it is missing**

A `fallback` block in the `content` array of a Claude API response stands for one model that ran and declined during the current turn, under the beta `fallbacks` parameter. `from.model` identifies the model that declined, and `to.model` identifies the one that continued.

```bash
echo "$response" | jq -r '.content[] | select(.type == "fallback") | "\(.from.model) declined; \(.to.model) continued"'
```

Sticky turns carry no block of this type, so use `usage.iterations` to detect that a fallback model served a turn.